Finding an acquisition target, screening deal flow and locating a new partner are the respective aims of corporate strategists, venture capital investors (VCs) and business development teams. Those three groups are the audience named for one plugin in the Claude marketplace, which addresses itself to people whose work involves private companies. The plugin built for them is CB Insights.